Anthropic's guide "The AI investment firm" gives Claude two tasks tied to regulation. Claude runs a first-pass check of the firm's outbound decks and letters against the SEC Marketing Rule. It also takes new regulatory releases and maps them to the firm's compliance calendar and to the policies that those releases affect.